# Decision guide: which Compliance API activity shows that something was removed or replaced?

The Claude Compliance API endpoint `GET /v1/compliance/activities` accepts an `activity_types[]` filter, which cannot be combined with `exclude_activity_types[]`. Choose the type by the object you are asking about. A vault is a workspace-scoped container on the API platform that stores credentials for agents.

| Question | Activity type | Identifying fields |
|---|---|---|
| Was one credential permanently deleted? | `platform_vault_credential_deleted` | `credential_id`, `vault_id` |
| Was a whole vault permanently deleted? | `platform_vault_deleted` | `vault_id` |
| Was a webhook signing secret rotated? | `platform_webhook_endpoint_secret_updated` | `webhook_endpoint_id` |
| Was a webhook endpoint reconfigured? | `platform_webhook_endpoint_updated` | `webhook_endpoint_id` |
| Was a webhook endpoint deleted? | `platform_webhook_endpoint_deleted` | `webhook_endpoint_id` |
| Was a workspace archived? | `platform_workspace_archived` | `workspace_id` |

If a credential such as "vcrd_01HX..." has disappeared, check both vault rows. The credential record names the vault it belonged to (such as "vlt_01HX...") and may name a `workspace_id`. Deleting a vault also deletes the credentials stored in it, so `platform_vault_deleted` can explain the loss too.

For a webhook endpoint that still exists, the choice lies between rotation and reconfiguration. Rotation of the signing secret invalidated the previous secret immediately, while a change to the endpoint's configuration has its own type. The update and delete records each have an optional `workspace_id`.

When the question concerns a whole workspace, the archive record's `workspace_id` gives the tagged ID of the workspace that was archived.